**`IZoomVideoSDKRawDataPipeDelegate`**

`IZoomVideoSDKRawDataPipeDelegate` is the interface that a C++ class implements to receive raw video frames in the Zoom Video SDK for Windows. The class overrides two methods: `onRawDataFrameReceived(YUVRawDataI420* data)`, which handles each frame, and `onRawDataStatusChanged(RawDataStatus status)`, which handles video turning on or off. This outline follows the example in the Zoom plugin's Windows Video SDK skill:

```cpp
class VideoRenderer : public IZoomVideoSDKRawDataPipeDelegate {
public:
    void onRawDataFrameReceived(YUVRawDataI420* data) override {
        int width = data->GetStreamWidth();
        int height = data->GetStreamHeight();
    }

    void onRawDataStatusChanged(RawDataStatus status) override {
        // Handle video on/off
    }
};
```